Integrations that reach across several services, or that need error handling throughout a codebase, call for typed API clients that fit the project's patterns and retry mechanisms built on utilities the project already has. Anthropic says its agentic terminal tool, Claude Code, produces both and also analyzes the API specifications involved. The claim was made in "How to integrate APIs seamlessly," an Anthropic article dated October 27, 2025.